**Q: Designing a tool for Claude to read lengthy contracts. Return the full text, or something smaller?**

For latency, design it to return only the page or the fields that the task needs, for example the renewal date and the termination clause. The rest of the document then stays out of Claude's context. On the Claude API, uncached input tokens add to time to first token on every call that sends them, so a narrower result leaves less to read.

The risk runs the other way: Claude may spend extra turns fetching content that it previously read inline, and the change can add a call or tokens elsewhere. Check this on an eval of your real tasks, timing both designs. Since the change edits `tools`, roll it out between conversations.